**Claude for M365 store listings and stored data**

A Claude for M365 store listing comes with its own add-in ID, but not with its own storage. Moving to a different listing, or to one published with a new ID, keeps stored data such as chat history and uploaded skills intact. All listings are served from `https://pivot.claude.ai`, and browser storage on the device follows that address instead of the ID.